The `audioop` module is no longer in the standard library as of Python 3.13, which causes trouble for any package that imports it without a condition. On that version, the required remedy is to run `pip install audioop-lts` once `pip install -e .` has finished. Python 3.12 avoids the extra step, so Anthropic's Picking the Right Model workshop guide prefers it. The package with the unconditional import in its base install is tau2, from Sierra's tau2-bench repository.